**The `disallowed-tools` frontmatter field in Claude Code**

`disallowed-tools` is a field that skills and slash commands in Claude Code can set in their frontmatter. Support for it arrived in version 2.1.152. Setting the field removes tools from the model, and the removal applies while the skill is active. Both skills and slash commands can use it.